Whichever method put the OAuth endpoints in place for an MCP server behind a Claude Enterprise MCP tunnel, the test afterward doesn't change. You might have edited `/.well-known/oauth-authorization-server` and `/.well-known/oauth-protected-resource` to publish split metadata, or an Owner might have entered an issuer and endpoints under **Tunnel OAuth configuration**. In either case, pick a device with access to the authorization endpoint (the sign-in URL), go to claude.ai, and connect the connector from your own connector settings.